Attached skills, the ones listed in a Claude Managed Agents agent's `skills` array, coexist with repository skills discovered under `.claude/skills` in a mounted GitHub repository. A shared name does not make one replace the other. When a repository skill matches the name of an attached skill, or of a skill from a second mounted repository, the agent has both available, and each is announced with its own path.